Some evenings, the bedtime-story generator in a parenting app fails halfway or takes far longer than usual. Its only developer reruns prompts by hand, hoping to reproduce the problem, and estimates token use from rough notes.

OpenTelemetry (OTel) tracing is the Claude Platform feature for this. The Claude API and the Anthropic SDK can trace Messages API requests, tool uses, and Managed Agents sessions. The traces help debug failed or slow requests and track latency and token spend.

There are two ways in, and they can be combined. SDK tracing means installing the Anthropic SDK and registering a tracer provider. API tracing means adding a destination in the Claude Console or with the Admin API, which requires the Admin permission. Claude Code can also do the setup from this prompt:

```text
Set up OpenTelemetry tracing with the Claude API and Anthropic SDK
```